Limiting merchant review to the segments that need attention was the aim of a planned feature called automatic quality scoring, in which Claude would assess its own translations before publication and flag those under a confidence threshold. A second planned feature, persistent brand memory, was meant to pick up each merchant's preferences over time with no extra setup of glossary rules. Both were future items, at the time of Anthropic's case study, on the roadmap of Reversia, a translation platform for Shopify stores.